Since the workspace ID is part of the URL on Claude Models on Google Cloud (Anthropic managed), an `anthropic-workspace-id` header isn't allowed on its requests. The `ant` CLI adds that header anyway if `ANTHROPIC_WORKSPACE_ID` is set or `--workspace-id` is passed, so avoid both. In a shell, with your own ID in place of `my-workspace-id`:

```bash
unset ANTHROPIC_WORKSPACE_ID
export ANTHROPIC_GOOGLE_CLOUD_WORKSPACE_ID=my-workspace-id
```

The flag form of the correct setting is `--google-cloud-workspace-id`.